**How do I add a skill to a Claude plugin, and will it only work in Claude Code?**

Create a folder under `skills/` at the plugin's top level and put a `SKILL.md` file in it. The file's frontmatter carries a `name` and a `description`, and the folder name has to match that `name`. A skill named `file-expense` therefore lives at `skills/file-expense/SKILL.md`:

```markdown
---
name: file-expense
description: File an expense report. Use when the user mentions a receipt, reimbursement, or expense, or asks to submit spending for approval.
---

To file an expense:

1. Read the amount, date, merchant, and currency from the receipt.
```

Each skill gets its own folder. Skills aren't limited to Claude Code: a plugin's skills load in chat, Cowork, and Claude Code.